Code execution, as a tool in the Claude API, began as a beta on May 22, 2025. At that launch the code execution tool enabled Claude to run Python code, and the code ran in a secure, sandboxed environment. This original version was Python-only. A second version, launched in beta on September 2, 2025, replaced it with Bash command execution and direct file manipulation.